**Testing note: exercising a Claude moderation parser without calling the API (Python)**

The parsing half of a Claude moderation function can be tested on fixed strings. Anthropic's `moderate_message(message, unsafe_categories)` is the binary example: Claude sets a Boolean `"violation"`, and when it is true Claude also lists the violated `"categories"` and gives an `"explanation"` of why the message is unsafe.

Its prompt says "Respond with ONLY a JSON object" and "Do not include markdown formatting or code fences in your response," as does the prompt in the risk-level example, `assess_risk_level`. The code picks the first block in `response.content` whose `type` is `"text"` and gives its `.text` directly to `json.loads`. Test fixtures should therefore be bare JSON strings.

```python
import json

def parse_verdict(text):
    assessment = json.loads(text)
    contains_violation = assessment["violation"]
    violated_categories = assessment.get("categories", []) if contains_violation else []
    explanation = assessment.get("explanation") if contains_violation else None
    return contains_violation, violated_categories, explanation

assert parse_verdict('{"violation": false}') == (False, [], None)
assert parse_verdict(
    '{"violation": true, "categories": ["Hate"]}'
) == (True, ["Hate"], None)
```

The first assertion checks the defaults for a clean message, which are an empty list and `None`. The second omits `explanation` from a violation and still passes, because the optional field is read with `assessment.get("explanation")`. The verdict is handled differently: `assessment["violation"]` is indexed directly, just as `assess_risk_level` indexes `assessment["risk_level"]`.